Priya runs a small tutoring business and spends most of her working day in Claude Code. She wants a complete web app for scheduling lessons, and she would rather not keep switching to a separate app-building site each time she changes or publishes something.

The Lovable plugin, listed in the Claude plugin marketplace on claude.com, fits that need. It connects Claude Code to Lovable's AI-powered app builder, so she can build, iterate on, deploy and manage full-stack Lovable apps without leaving Claude Code. In practice she would create the scheduling app with `/lovable:build`, request changes with `/lovable:iterate`, and look after its Cloud Postgres database with `/lovable:db`. Publishing to a live URL happens from the same place, after she confirms it.